Where a Claude Code settings file is applied affects which of its properties work. The sample files in the `examples/settings` folder of the anthropics/claude-code GitHub repository can go at any level of the settings hierarchy, yet some properties have an effect only when enterprise settings specify them. The folder's README gives three examples of properties with this enterprise-only condition: `strictKnownMarketplaces`, `allowManagedHooksOnly` and `allowManagedPermissionRulesOnly`.